`./scripts/mock` starts the mock server that most tests in the anthropics/anthropic-sdk-java repository run against. With `--daemon` it runs in the background on 127.0.0.1:4010, and without that flag it runs in the foreground. A contributor starts it by hand first in order to keep one server running across several test runs, since `./scripts/test` detects a running server and reuses it.

```sh
$ ./scripts/mock --daemon   # background, on 127.0.0.1:4010
$ ./scripts/mock            # or in the foreground
```